**Q: My MCP client got an `iss` from a server whose metadata doesn't say it supports that parameter. RFC 9207 says to throw the response away, so I should, correct?**

Under SEP-2468, the Model Context Protocol (MCP) proposal from 2026-03-25, you compare instead. RFC 9207 §2.4 does say clients SHOULD discard responses carrying the issuer (`iss`) parameter from servers that don't set `authorization_response_iss_parameter_supported`, but it explicitly leaves the decision to local policy. SEP-2468 considered that strict reading and chose comparison: check the received `iss` against the expected issuer and accept the response if they match. Rejection on mismatch stays unconditional, whether or not the server advertises support. SEP-2468 is a Final, historical record, so the current MCP specification has the authoritative rule.